Four tools, Read, Glob, Grep and Edit, are named as allowed for the Claude Cookbooks slash command that adds notebooks to `registry.yaml`. The list sits in the metadata at the top of the command file as a single line:

```yaml
allowed-tools: Read,Glob,Grep,Edit
```

Edit is the tool the instructions name for appending the approved entry. That line belongs to `.claude/commands/add-registry.md` in anthropics/claude-cookbooks, the `add-registry` command.